**Our clinic's software team wants to use Claude with patient data. What is the "unified HIPAA configuration," and does it reach Claude Code?**

It does. The unified HIPAA configuration is an organization-level setting on Claude Enterprise plans. It is meant for organizations that handle protected health information (PHI) and have a Business Associate Agreement (BAA) with Anthropic.

Its scope takes in chat, Claude Code (local mode), Cowork (local mode), unified Claude, Claude Code cloud sessions, scheduled tasks that run in the cloud, and Remote Control. "Local mode" refers to a local session as opposed to a cloud session. The configuration also restricts features in these products. Being in scope doesn't mean switched on: cloud sessions, cloud scheduled tasks, and Remote Control are covered by your BAA only once the configuration is applied and an Owner has the feature turned on.